Three front ends were on the marina software team's whiteboard: a backend service, an autonomous agent, and dock staff chatting in claude.ai. All three should read berth reservations from a server inside the marina's private network.

MCP tunnels on Claude Platform, a research preview, cover two of the three. A tunnel connects a workspace to private Model Context Protocol (MCP) servers. It becomes active when two conditions hold: it has an active CA certificate, and the tunnel stack (cloudflared plus Anthropic's proxy, both running in your network) is connected. From then on, the Messages API and Claude Managed Agents can both reach the reservation server.

The staff chat needs a different route. Tunnels created through the Claude Console are not available as connectors in claude.ai. Reaching the same server from claude.ai takes a separate MCP tunnel in Claude Enterprise, with its own network requirements and security model.